**I assumed permission modes were independent of the model. Can I use auto mode with whichever model my agent runs on?**

That assumption doesn't hold for this mode. Auto mode (`auto`) in the Claude Agent SDK, where a classifier model allows or blocks actions such as shell commands before they run, has requirements for both the model and the provider. Some models are not supported.

You can run into this in two ways. While an unsupported model is active, asking for auto mode fails with `Cannot set permission mode to auto: auto mode unavailable for this model`. And on Claude Code v2.1.299 or later, moving a session that is already in auto mode to an unsupported model with `set_model()`, `setModel()`, or `applyFlagSettings()` changes that session to `default` mode.